`MeetingStatus` describes the state of a meeting in the Zoom Meeting SDK for Linux, and `GetMeetingStatus()` on `IMeetingService` returns it. Seven values appear in the Linux reference of the partner-built Zoom plugin (`anthropics/knowledge-work-plugins`), running from no meeting at all to waiting for the host:

```
MEETING_STATUS_IDLE            No meeting
MEETING_STATUS_CONNECTING      Connecting
MEETING_STATUS_INMEETING       In meeting
MEETING_STATUS_RECONNECTING    Reconnecting
MEETING_STATUS_FAILED          Failed
MEETING_STATUS_ENDED           Meeting ended
MEETING_STATUS_WAITINGFORHOST  Waiting for host
```